An account manager or seller planning an upsell needs three answers: what more the existing customer should buy, which person to raise it with, and the timing. One check comes ahead of those answers, namely whether the customer's current deployment is demonstrably working. Claude's Humantic AI plugin, made by Humantic AI, Inc., handles this sequence through its `expansion-play` skill.